**Does the Claude API reserve my whole `max_tokens` value against the output limit when a request starts, the way it estimates input?**

No. The two token limits work differently. Input tokens per minute (ITPM) is estimated at the beginning of a request, and that estimate is corrected during the request to match the input tokens actually used. Output tokens per minute (OTPM) is applied in real time and counts only what the model generates. If you allow 8,000 tokens and the reply is 300 tokens long, 300 tokens count toward OTPM. Raising `max_tokens` has no rate limit downside. The parameter is spelled `maxTokens` in Java and PHP and `MaxTokens` in C# and Go.